An engineering manager, Viktor, was asked why spending on automated code reviews had jumped in the middle of the month. He wanted to see which days were expensive and what had set off the reviews on those days. His fallback was a spreadsheet assembled by hand.

The Code Review analytics page now shows this. In the Claude Code 2.1.359 release (January 5, 2027), Code Review added a chart to the cost card on that page. The chart plots billed cost per day, split by what started each review. Viktor opens the Code Review analytics page, finds the cost card, and looks for the days that stand out. The split then tells him how each day's billed cost divides among the things that started the reviews, which answers the question he was asked.